**Q: iVerify, Strider, Synack's Sara: what does each cover?**

All three companies appear under Cybersecurity in Anthropic's "Powered by Claude" directory of businesses that use Claude. iVerify offers mobile EDR (endpoint detection and response) for iOS and Android, protecting against fileless malware, smishing, malicious apps, ransomware and credential theft. Strider offers an AI-driven Strategic Intelligence Platform that fuses proprietary and customer data to give insight into nation-state risks and competitive threats. Sara stands for Synack Autonomous Red Agent. According to Synack's listing, it enhances the company's Penetration Testing as a Service (PTaaS) platform by combining autonomous AI capabilities with human-in-the-loop analysis for risk-based security validation.